Base pricing for Claude Opus 4.7 (`claude-opus-4-7`) is quoted per million tokens, abbreviated MTok. Input costs $5 / MTok and output costs $25 / MTok, so an output token is five times the price of an input token. Requests sent through the Batch API receive a 50% discount on input and output alike, which works out to $2.50 / MTok for input and $12.50 / MTok for output.